# Decision guide: does your Claude Code status line need `refreshInterval`?

Claude Code re-runs a status line script, the command that fills the bar at the bottom of the interface, when certain events occur. The optional `refreshInterval` field adds a fixed timer, in seconds, with a minimum of `1`. The choice depends on what makes your displayed values change.

**Leave it unset when values follow session events.** The script already runs again when an assistant message arrives, when `/compact` finishes, when the permission mode changes, when Vim mode toggles, and when you change the `command` in `statusLine`.

**You don't need it just to catch a reset or an expiry.** Two moments in the script's most recent input act as triggers. Claude Code re-runs the script when a rate-limit window in that data reaches its `resets_at` time, and when a warm prompt cache in that data reaches its `expires_at` time.

**Set it when values move while the main session is idle.** Event triggers can fall silent then, as when a coordinator waits on background subagents. A clock, or git state that those subagents are changing, would go stale without a timer.

```json
{
  "statusLine": {
    "type": "command",
    "command": "~/.claude/statusline.sh",
    "refreshInterval": 5
  }
}
```

With this setting, each elapsed five-second timer is one more trigger alongside the events. Token cost isn't a factor in picking the interval, because the status line runs locally and uses no API tokens.